**Q: Do I open a session first in Claude Managed Agents and attach an agent afterward? Trying to sketch the order before I write any code.**

Reverse that. The minimal end-to-end code path in Claude Managed Agents starts with the agent:

```
agent -> environment -> session -> stream
```

The session comes third, after the agent and the environment, and streaming comes last.

Architecturally, the product is built from four concepts: agents, sessions, environments and vaults. Vaults, which hold credentials, are part of the architecture but don't appear in the minimal path above.

One step precedes all of this. First-run onboarding has prerequisites as well as account and region requirements, so confirm that you meet them before you begin coding.